During a planning meeting, a mentor asks a student teacher three things about tomorrow's math lesson: what lasting idea it serves, what the children should be able to do afterward, and what they must already know.

Those questions match the second section, "Learning goal", of a math plan built with the `k12-lesson-plan-creation` skill from Anthropic's k12-teacher-skills repository. It holds three items. The Big Idea is the enduring understanding, stated in one sentence. The SWBAT is the "students will be able to" statement. The Prerequisite gives the prior standard by its code, followed by one plain sentence on what students can already do and how today builds on it. The prior standard is cited by code because the plan quotes a standard verbatim only once, in "At a glance".